**`Aggregate()` and `CollectAsync` in the Anthropic C# SDK**

`Aggregate()` and `CollectAsync` are methods of the Anthropic C# SDK whose moment of return changed in version 12.56.0 (2026-10-14). Before that release they returned at the `message_stop` event of a streamed response. Version 12.56.0 made both of them return when the response body ends. The arrival of `message_stop` is therefore no longer what completes either call.